"It looks like a plain table," Rashid told his director after asking Claude for a polished planning workbook. He had glanced at what appeared in the conversation, found no dropdowns or shaded cells, and was about to rewrite his prompt.

What he saw was the in-chat preview, which shows only the basic structure of an Excel workbook that Claude creates. Several features don't appear in previews: advanced formulas, conditional formatting with color scales, data validation dropdowns, frozen header rows and professional typography. They are in the file itself, and the real workbook is significantly more polished than the preview suggests. Rashid's next step is to open the actual Excel file and review the sheets there. If something still needs changing after that review, he can give Claude specific feedback based on what the file contains.